`effort` sets the limits on disabling thinking for Claude Haiku 5.5. With `effort` at `high` or below, the Claude API accepts `thinking: {type: "disabled"}`. With `xhigh` or `max`, the same setting returns HTTP 400. A per-message effort change, meaning a different effort level for one message in the conversation, is also a 400 on Claude Haiku 5.5 while thinking is off.

```json
{
  "thinking": {"type": "disabled"},
  "output_config": {"effort": "high"}
}
```